Omar builds a status card for a marketing agency that generates ad variations in bulk with Claude. After someone stops a job, the card should show a breakdown of outcomes and a link to the output. He needs the field names.

The Claude API's Cancel a Message Batch endpoint (`POST /v1/messages/batches/{message_batch_id}/cancel`) shows both in its example response. The `request_counts` object holds five counts, and `results_url` follows the form `https://api.anthropic.com/v1/messages/batches/{message_batch_id}/results`:

```json
"request_counts": {
  "canceled": 10,
  "errored": 30,
  "expired": 10,
  "processing": 100,
  "succeeded": 50
},
"results_url": "https://api.anthropic.com/v1/messages/batches/msgbatch_013Zva2CMHLNnXjNJJKqJ2EF/results"
```

Omar's card gets five rows: `canceled`, `errored`, `expired`, `processing` and `succeeded`. The counts are totals, so finding which ad variations were canceled requires the individual results within the batch.